**Two ways Claude Opus 5 produces more text**

Claude Opus 5 shows two verbosity tendencies that prompts often need to tune. The first appears in conversation: its default user-facing responses are longer than those of prior Opus models. The second appears in agentic sessions, where the model works through a task with tools. There it narrates readily and tends to announce what it is about to do, so its output per message is often longer than prior models produced. Both respond to explicit prompting, with a conciseness instruction for replies and guidance on update cadence for narration.